An error returned by the Claude API for a request that names `claude-opus-4-1-20250805` has a known cause: that ID belongs to a model that has been retired. Anthropic's changelog entry dated Aug 5, 2026 stated that requests to this ID now fail with an error. The model behind the ID is Claude Opus 4.1.